`com.anthropic` defines the scope of the license change in the Claude API Java SDK. With the Java release for API version `2026-10-21`, all artifacts under that name are licensed under the Apache License, Version 2.0, and none is left out. Versions published before that release remain under the MIT License. Your Java code needs no edits for this, but if you track dependency licenses, update the entry for each such artifact you upgrade.